**Q: My Claude Code mod depends on another plugin that extends the `$` API. I assumed I'd have to hand-write type declarations for those extra methods. Do I?**

Look in your mod's `.claude-plugin/types/` directory first, because Claude Code generates those declarations. For each plugin that your `plugin.json` lists under `dependencies`, that directory holds a subdirectory named for the plugin. The `index.d.ts` inside it declares what that plugin adds to the mods API, the `$` object that every hook receives. A mod listing two plugins under `dependencies` gets two such directories.

These files arrive with the rest of the type definitions, which Claude Code writes when it loads a mod from `--plugin-dir` in an interactive session or loads a mod that Claude wrote for you. Mods need Claude Code v2.1.287 or later.